A dependency-audit bot posts the model's reply straight into pull request comments, reading the response text without looking at why generation stopped. Its maintainers, whose organization is verified for Claude Mythos access, are replacing Claude Mythos 5.1 with Claude Mythos 5.2 and ask what else to do besides changing the ID.

Response handling comes first. Code calling Claude Mythos 5.2 through the Messages API should handle `stop_reason: "refusal"`, which marks a declined request, and read `stop_details.category` before the response content.

Three review tasks follow. The team re-runs its effort sweep, comparing `effort` levels on the new model. It records fresh cost and latency baselines; Claude Mythos 5.2 costs $8 USD per million input tokens and $40 USD per million output tokens, against $10 and $50 on Claude Mythos 5.1. It also reviews the system prompts, skills and other instructions carried over from the earlier model.